**WooCommerce Sales & CRO - Automations.app: An Overview**

WooCommerce Sales & CRO - Automations.app is a plugin listed in the Claude marketplace for people working on WooCommerce stores. Woo is the short name for WooCommerce, and CRO stands for conversion rate optimization. The plugin starts from a store URL, which it audits to find the points where shoppers drop off.

The plugin bundles ten WordPress ecommerce skills. According to its marketplace listing, those skills cover four areas:

1. Conversion rate optimization (CRO)
2. Product variations
3. Coupon profitability
4. Shipping and payment troubleshooting

The troubleshooting coverage applies to two kinds of checkout, Checkout Blocks and classic checkout, so shipping and payment problems in either one fall within the stated scope.

Beyond diagnosis, the plugin supports planning work. A store owner can use it to plan popups, signup forms, email campaigns and cart recovery. Testing follows the planning, and its purpose is to learn which of the changes drive more sales and profit.

Taken together, the listing describes three activities for WooCommerce Sales & CRO - Automations.app: auditing a store URL for shopper drop-off, planning changes in the four forms named above, and testing those changes against sales and profit.